Free and with no account, a person working in Claude can have a Postgres, MySQL or SQLite query checked, fixed, converted or explained, and can ask questions of a data file in CSV, Excel, Parquet or SQLite format. That is the offer stated in the Claude marketplace listing for the plugin called Supersql.